The address api.markifact.com is where the Markifact connector connects. That connector is bundled with two components, one called microsoft-ads for Microsoft Advertising (Bing Ads) tasks and one called getting-started for learning the plugin's workflow. Together, the connector and these two components make up what is included in the Claude marketplace plugin Microsoft Ads by Markifact.